**Finding a model that no longer shows up**

Old job logs at a logistics firm mention a Claude model that Hana, who is cleaning up the pipeline, cannot find when she asks the API which models exist. She wonders whether the name was a typo.

It may simply be retired. By default, the Claude API's List Models endpoint (`GET /v1/models`) returns only `active` and `deprecated` models. Models in the `retired` stage appear only when `retired` is requested explicitly. The optional `lifecycle[]` query parameter controls this: it takes up to 3 values from `active`, `deprecated` and `retired`, and returns models in any of the stages given.

```bash
curl -g 'https://api.anthropic.com/v1/models?lifecycle[]=retired' \
    -H 'anthropic-version: 2026-10-21' \
    -H "Authorization: Bearer $ANTHROPIC_API_KEY"
```

The `-g` flag stops curl from interpreting the brackets. If Hana later wants a list without deprecated models, she can filter on `active` alone.